**How to retire two Claude Platform beta headers**

Two APIs left beta in December 2026, and each stopped requiring its beta header. Handle them separately, because the Plugins API changes its output when the header goes away.

**1. Remove the telemetry header.** OpenTelemetry export, which sends spans for Claude API requests to a destination that you configure, came out of beta on December 16, 2026. From that date the telemetry destinations API no longer required `telemetry-destinations-2026-08-11`.

**2. Check anything that reads destination URLs from the Activity Feed.** On the same date, the Compliance API Activity Feed narrowed what it records in `platform_telemetry_destination_created` and `platform_telemetry_destination_updated` activities. New activities hold the scheme, host, and any port of each destination URL and nothing more. Older activities still hold the full URL. A script that tells destinations apart by the rest of the URL won't find it in newer activities.

**3. Confirm the version header before you drop the plugins header.** The Plugins API lets Claude Enterprise organizations inventory their plugins, publish new versions from their own pipelines, and control who can use each plugin. It left beta on December 14, 2026, and `ce-plugins-2026-09-01` became unnecessary. A request that omits it must include a valid `anthropic-version` header.

**4. Fix comparisons on scan reasons.** The spelling of `content_scan.reason` depends on the header:

| Request | Example value |
|---|---|
| Without `ce-plugins-2026-09-01` | `credential_exposure` |
| From an SDK or `ant` CLI release that sends the header | `credential-exposure` |

Search for code that compares these values before you upgrade an SDK or the `ant` CLI. This Python helper accepts either spelling:

```python
def is_credential_exposure(reason: str) -> bool:
    return reason.replace("-", "_") == "credential_exposure"
```